**Q: For a Zoom REST `429` or `5xx`, the Zoom plugin's distributed architecture says to retry with backoff and then queue the command rather than drop it. Do I have that right?**

You do. The fallback matrix in the Zoom plugin's reference "Distributed Meeting Creation and Event Processing with Fallbacks" (anthropics/knowledge-work-plugins) pairs each failure with a primary response and a fallback. For REST `429` / `5xx`, the primary response is to retry with backoff, and the fallback is to queue the command for delayed retry. Backoff means waiting longer between attempts. The reference's example helper grows the delay exponentially up to a maximum and adds jitter, a small random extra wait:

```ts
function backoff(attempt: number, baseMs: number, maxMs: number) {
  const exp = Math.min(maxMs, baseMs * 2 ** attempt);
  const jitter = Math.floor(Math.random() * Math.min(250, exp / 4));
  return exp + jitter;
}
```